A data architect at a logistics company already has tools that reach the warehouse and documents that define the company's metrics. He wonders what one more layer could add. The Claude marketplace listing for the WisdomAI plugin answers by separating three roles. Connectors provide access to data. Catalogs and semantic layers provide definitions. The WisdomAI harness, the listing's name for the layer that WisdomAI supplies inside Claude, applies both at runtime. In this account access and definitions come from the first two kinds of component, and the harness is the part that puts them to use when a question is asked. The listing says it does so by, among other steps, selecting the right context for each question and verifying results.